With no further arguments, `ant profile list` shows the profiles known to the `ant` CLI, the Claude Platform command-line tool. Each profile is a named sign-in: `default` is the active one until another is made active, and `ant auth login --profile <name>` creates a new profile if that name doesn't exist yet. The command belongs to the `ant profile` subcommands, alongside `get` and `set`.

```bash
ant profile list
```